**Two ways past the keyboard-tool constructor error**

A desktop driver with keyboard support fails at construction, with a configuration error, when it has no approval function. That check belongs to the computer toolset in the Claude Python and TypeScript SDKs (beta) and is triggered by implementing `type`, `key` or `hold_key`. One remedy is to switch those tools off through `configs`. The other is to supply the `confirm` callable, as this Python code does with your own `MyDesktop` driver class, `display` object and `ask_user()` function.

```python
def confirm(context) -> bool:
    return ask_user(f'Allow the "{context.member}" tool?')

desktop = MyDesktop(display, confirm=confirm)
```